**Code review: a Python tool loop that drops thinking blocks**

A pull request adds an inventory agent on the Messages API with the Python SDK and `claude-opus-5-6`. It requests `thinking={"type": "adaptive", "display": "summarized"}`, so interleaved thinking (Claude's reasoning between tool calls) can be read in each response. The history is built like this:

```python
calls = [b for b in response.content if b.type == "tool_use"]
messages.append({"role": "assistant", "content": calls})
```

**Comment 1: return the response whole.** The filter discards thinking blocks along with any text. Each of Claude's responses has to go back complete, thinking blocks included, when the next tool result is sent. Append the full content, then the result with the matching ID:

```python
messages.append({"role": "assistant", "content": response.content})
messages.append({"role": "user", "content": [{
    "type": "tool_result",
    "tool_use_id": tool_use_id,
    "content": result_text,
}]})
```

**Comment 2: inspect every response.** The draft logs thinking from the first response only. A response to a request that carries a tool result can open with reasoning about that result, so run this after each call to `client.messages.create`:

```python
for block in response.content:
    match block.type:
        case "thinking" if block.thinking:
            print(f"Thinking: {block.thinking}")
        case "tool_use":
            print(f"Tool call: {block.name}")
        case "text":
            print(block.text)
```

The guard `if block.thinking` skips thinking blocks that have no text.

**Comment 3: choose the right feature for the user interface.** The pull request reuses thinking text as a status label between calls, although the design asks for no visible reasoning. Progress updates are meant for that job, so switch the label to them.